**Our style guide says all developer text must speak directly to the reader as "you". Does that carry over to Agent Skill descriptions?**

Make an exception for this field: an Agent Skill's `description` is always written in third person. The text gets injected into Claude's system prompt, and an inconsistent point of view there can cause discovery problems. Second person is off the table, and so is first person:

- Good: "Processes Excel files and generates reports"
- Avoid: "You can use this to process Excel files"
- Avoid: "I can help you process Excel files"

In the `SKILL.md` frontmatter, that looks like this:

```yaml
description: Processes Excel files and generates reports
```

Keep that voice, then add a statement of when the Skill should be used.